"The resource is the whole bucket, so can Anthropic see every file name?" asks a reviewer at a karaoke-app maker, reading the listing grants for its Enterprise Frontier Safeguards (EFS) customer-held Amazon S3 bucket.

The resource is indeed the bucket ARN, but an `s3:prefix` condition limits object listing for each role. Media-erasure shows the pattern:

```yaml
Action: s3:ListBucketVersions
Resource: {"Fn::Sub": "${RetentionBucket.Arn}"}
Condition:
  StringLike:
    s3:prefix: ["media/*", "safeguards-data/media/*"]
```

The read role has `s3:ListBucket` and `s3:ListBucketVersions` for `slab/*`, `media/*` and `slab-manifest/*`. Maintenance has only `s3:ListBucket`, for those three plus `inventory/*`, so it cannot list versions. Verify lists versions under `verify/*`, and it also holds `s3:ListBucket` for `inventory/*`, a grant that Anthropic did not use when the template was written. Every prefix is repeated under `safeguards-data/`.